A refusal fallback is a second model that re-serves a Claude API request after a policy decline. The feature is relevant to Claude Fable 5.2 (`claude-fable-5-2`) and takes effect only when the developer opts in. In its server-side beta form, the fallback model handles the declined request inside the same call. That form is documented only for the Claude API and Claude Models on Google Cloud (Anthropic managed). With no fallbacks configured, a refused request simply stops. Go code written for `claude-fable-5-2` should include fallbacks by default.